Four aims shape one design for sandboxing Claude Managed Agents tools: a human-chosen upper limit (the ceiling) on each kind of agent's access; proof by OpenShell's prover that any policy a sandbox runs stays inside that limit; starting access based on what the agent's sessions were observed using in staging, merged by a person; and a record of each step. The reference built around these aims places each session's tools in an NVIDIA OpenShell sandbox. It is openshell-policy, in the `managed-agents/self-hosted-sandboxes/openshell-policy` directory of anthropics/claude-quickstarts.